Requests that name `claude-opus-4-7` continue to work, which can leave a maintainer unsure whether anything needs to be done. Anthropic's recommendation is to consider a migration, since Claude Opus 4.7 is now a legacy model even though it remains available. The destination it names is the Opus model that is current on Claude Platform: Claude Opus 5.6. The differences to expect during the move are covered in the Claude Opus 5.6 migration guide.